**The `tools` array in a Claude API request**

`tools` is the array in the request body through which you pass tools (functions Claude may ask you to call) to the Claude API. Each entry is a JSON schema with three parts. `name` identifies the tool, `description` says what it does, and `input_schema` lays out the inputs it takes. In TypeScript, an array with one tool looks like this:

```typescript
const tools = [
  {
    name: "get_weather",
    description: "Get today's current weather for a city.",
    input_schema: {
      type: "object",
      properties: {
        city: { type: "string", description: "The city to check" }
      },
      required: ["city"]
    }
  }
];
```